**Q: Which includes do I need for local recording with the Zoom Meeting SDK on Windows?**

Three C++ headers are required, according to the local recording guide in the Zoom plugin for Claude (anthropics/knowledge-work-plugins):

```cpp
#include <meeting_service_interface.h>
#include <meeting_service_components/meeting_recording_interface.h>
#include <meeting_service_components/meeting_participants_ctrl_interface.h>
```

The first sits at the top level, and the other two are under `meeting_service_components/`. The participants header may look unrelated to recording, but the guide's setup code also fetches an `IMeetingParticipantsController` with `GetMeetingParticipantsController()` and notes that it is needed for permission checks. The guide's event listener header file includes `meeting_recording_interface.h` together with the standard `<functional>` header.